To ask Claude about a document already uploaded with the Files API, a PHP developer builds a user message with two content blocks: one that references the file and one that states the request. Below, `$file` is the result of an earlier `$client->files->upload()` call (Anthropic PHP SDK 0.43.0 or later, no beta header).

```php
$message = $client->messages->create(
    model: 'claude-opus-5-6',
    maxTokens: 1024,
    messages: [['role' => 'user', 'content' => [
        ['type' => 'document', 'source' => ['type' => 'file', 'fileID' => $file->id]],
        ['type' => 'text', 'text' => 'Summarize this document.'],
    ]]],
);
```

The document block's source has type `file`, and in PHP the identifier goes under a key spelled exactly `fileID`.